**Repo reshuffle: fine to move the bucket's Terraform file away from its state?**

*We're tidying up infrastructure code. The setup file that came from the Claude Console for our Enterprise Frontier Safeguards bucket looks like a one-time artifact.*

Treat the file and its state as a pair that stays together. When the setup file for an Enterprise Frontier Safeguards (EFS, in beta) customer-owned bucket is missing, Terraform plans to destroy everything that remains in the state. The `prevent_destroy` protection no longer stops it in that situation.

This holds while you're retiring the bucket as well. The last step of that process is a targeted `terraform destroy` that removes only Anthropic's grants, using your last apply's values, and anything still in the state afterward is exposed if the file goes away.